An engineer on a language-tutoring app wants a dashboard light that shows green when a lesson's reasoning carried over intact and red when it did not.

The `input_transformations` array in Claude Messages API responses gives that signal, provided requests carry the beta header `thinking-binding-controls-2026-08-01`. It reports on preserved thinking, under which models such as Claude Sonnet 5.5 check that a replayed `thinking` block still matches the conversation it came from.

An empty array, `[]`, is the green case: no thinking block was dropped and none failed the check. Otherwise the array has one entry for each affected block. Entries come in two types: `thinking_dropped`, for a block that was removed, and `thinking_mismatch_allowed`, for a block that failed the check but still reached the model. The dashboard can show red whenever either type appears and count the entries to show how many blocks were involved.